**Lab exercise: watch a skill gain versions**

*Goal:* use the Anthropic Terraform provider to see when an `anthropic_skill`, a folder of files published as a skill, gets a new version, and which version a Claude Managed Agents agent uses.

**Step 1. Lay out the folder.** Create a `SKILL.md` whose frontmatter `name` is `release-notes`. The skill's single top-level folder must carry that same name and contain `SKILL.md` directly, and every `path` must start with it.

**Step 2. Declare two files.** Give each `file` block a `path` and either `source` (a file on disk, text or binary) or `content` (inline text), never both.

```hcl
file {
  path   = "release-notes/SKILL.md"
  source = "release-notes/SKILL.md"
}
file {
  path    = "release-notes/tone.md"
  content = "Write in the past tense."
}
```

Apply, then record `latest_version_id`.

**Step 3. Attach it.** List the skill in an agent's `skills` argument and leave `version` out.

**Step 4. Edit `tone.md`.** Change the `content` string and apply. *Expected:* a new version exists and `latest_version_id` differs from your record. The agent uses this version, since a skill listed without `version` resolves to the latest.

**Step 5. Publish from elsewhere.** Have a partner publish a version of the skill outside Terraform, then run `terraform plan`. *Expected:* a "Skill changed outside Terraform" warning. The plan has no way to show what your partner altered in the files.

**Step 6. Apply again.** *Expected:* Terraform publishes the files that you declared as a further version, which becomes the latest and therefore the one the agent uses.